**My managing partner just said "we need an AI policy." How do I start that in the ai-governance-legal plugin?**

Use the policy-starter skill from Anthropic's claude-for-legal repository. Run it bare, or add an optional scope hint such as 'firm-wide', 'legal team only' or 'update existing'. The skill's own examples look like this:

```
/ai-governance-legal:policy-starter
/ai-governance-legal:policy-starter "we need an AI policy for our 30-lawyer firm"
/ai-governance-legal:policy-starter "update our existing policy for the 2026 state AI laws"
```

Your partner's wording is one of the requests the skill is meant for. The others it lists are "draft an AI policy", "build an AI usage policy" and "our firm needs a GenAI policy", along with similar requests for a first-cut internal AI policy. The result is a draft for attorney review.